Typically no obligations attach to the public domain dedications CC0, Unlicense and WTFPL, but some of them are contested where a jurisdiction doesn't recognize dedication to the public domain. Attribution and keeping the license text are what permissive licenses ask for: MIT, BSD-2-Clause, BSD-3-Clause, Apache-2.0, ISC, Zlib and, listed here as well, Unlicense. Apache-2.0 goes further with a patent grant and a NOTICE requirement. These two buckets come from the classification table Claude applies under the `oss-review` skill in the ip-legal plugin of Anthropic's claude-for-legal repository.